CREparser Lease Abstraction lists 19 tools in total on its Claude marketplace page. Five of them are:

- `lease_save_template`
- `lease_save_review`
- `lease_load_review`
- `lease_export`
- `lease_account`

The connector produces lease abstracts with each term linked to its highlighted clause. Of its 19 tool names, 15 start with `lease_`, two start with `loi_` and two start with `consent_`.